Salesforce's token response names a URL, and Claude Tag then restricts the access token to that URL's host. Any service whose response does the same gets the same treatment. For an `oauth2_jwt_bearer` credential in the beta Claude Tag API (Claude Enterprise organizations only), the practical consequence is that other listed hosts don't receive the token, and if this one host is absent from `allowed_hosts`, none of Claude's requests carry it. The response field responsible is `instance_url`.